**Q: Trace can't be completed. What happens to the item?**

That depends on how the item would rank. The Early Reachability Audit, stage 2 of the attack-surface-analysis skill in the Claude Security plugin for Claude Code, proves each reachability claim with a recorded trace from a named entry point. An item without one is unproven, so it is left out of all counts and listed separately. There is one further instruction: when a trace cannot be completed but the item would rank high on exposure and complexity, Claude is told to pause and ask the user. Exposure here means how many boundaries, such as authentication, the path is reachable before.